**Q: Our CI job fires a Claude Code routine when a build fails, and then... nothing. How do I actually see what Claude is doing?**

Read `claude_code_session_url` from the response. When you POST to the experimental routine fire endpoint, `https://api.anthropic.com/v1/claude_code/routines/{routine_id}/fire`, it starts a session from your routine (a saved prompt, repositories and connectors in Claude Code on the web) and returns a link to that session on claude.ai, for example `https://claude.ai/code/session_01HJKLMNOPQRSTUVWXYZ`.

Open that link in a browser and you can watch the run, review the changes, or continue the conversation. The HTTP call itself does not stream output or wait for the session to finish, which is why your job looks quiet. Printing the URL in the CI log gives you a way to reach the session afterward.